A business reporter covering retail needs the company's own explanation of why it released an AI stylist. For J.Crew's Style Advisor, launched on JCrew.com on November 12, 2026 and built with Claude, that explanation came from Libby Wadle, Chief Executive Officer of J.Crew Group. She said J.Crew is challenging the traditional model of online shopping, "moving beyond individual product searches toward a more connected and inspiration-led experience." Wadle also said that through its work with Anthropic, J.Crew is bringing together decades of its styling, merchandising and creative expertise. The reporter can attribute both points to Wadle as her statement at the launch.